Approval for Access Transparency and an active Access Transparency are two different states. The feature records views of covered content by Anthropic personnel, and approval alone doesn't turn it on. Enterprise Frontier Safeguards and Enterprise Data Controls each include the approval, so organizations with either one already hold it. An organization with neither asks its Anthropic account representative. The approval is checked before attaching a customer-managed encryption key (CMEK).